**`~/.claude/remote/` on a remote machine**

`~/.claude/remote/` is the folder on a remote machine where Claude Desktop installs Claude Code and a helper program. The installation happens when you first connect to that machine for an SSH session, which runs Claude Code remotely while you work in Desktop. The remote home directory needs about 1 GB free, and it has to be on a file system that isn't mounted `noexec`.